Amazon Bedrock is the route through which Rocket Money accesses Claude for its production financial agent. Every part of the system, from the classifier that reads incoming requests to the single-purpose subagents that act on them, is served that way. The agent in question is Rowan, which Rocket Money users contact by text message with plain-language questions about their money.